A thin adapter is what `/claude-api build-eval` adds to an existing harness, the script that runs a Claude app over eval inputs. The adapter emits `results.jsonl` and `traces/` in the shape the eval report expects, and that shape is the only contract the report needs. The harness itself is kept and is not replaced by the workflow's scaffold. An existing grader receives similar treatment: it is wrapped, not rewritten.